The `cease-desist` skill in the `ip-legal` plugin of `anthropics/claude-for-legal` includes the rule "Respect the approval matrix." Claude is to find the approver for the cease-and-desist (C&D) row under `## Enforcement posture → Approval matrix` in the user's practice profile, and to pull any automatic escalations as well. Both must be surfaced in the pre-delivery gate, the checkpoint that runs before a final letter is written, and the skill adds "do not smother them."